Midway through translating a product manual in Claude Desktop, Ingrid gets the notice that she has hit her usage limit. She remembers having a free refill on her account and starts to click away from the notice to go hunting through menus.

She can stay where she is. The refill is a Claude limit reset, offered occasionally to eligible plans, and the "Reset for free" button for it appears on the message Claude shows when a limit is reached. It's the same button found in the Limit resets section of Settings > Usage, so either route redeems the reset. The button is available in Claude on the web, Claude Desktop, and the mobile apps, but not currently in Claude Code in a terminal or IDE. Once Ingrid uses the reset, it can't be undone.